`claude_tag_user_id`, on rows from the legacy Claude Enterprise report `GET /v1/organizations/analytics/cost_report` (scope `read:analytics`), holds a Slack user ID such as `U0123ABCDEF`, not a claude.ai user ID. It identifies the member to whom Claude Tag (Claude in Slack) usage is attributed and is populated only when it is in `group_by[]`. It is null for usage outside Claude Tag and for Claude Tag usage with no single user, such as `monitoring` and Claude-initiated `proactive` usage, so per-user rows can add up to less than the Claude Tag total. It cannot be combined with `group_by[]=rbac_group_id` or the `rbac_group_ids[]` filter.